# How to turn on refusal fallbacks for Claude Fable 5.2

Safety classifiers on Claude Fable 5.2 (`claude-fable-5-2`) may decline a request. The Claude Messages API reports the decline as a successful HTTP 200 response whose `stop_reason` is `"refusal"`. Server-side fallbacks, a beta feature, let a second model take over: after a policy decline, the API runs the same request again on the fallback model within the same call. The feature is opt-in, and a request that lacks the `fallbacks` parameter simply stops when declined. Include it by default on Claude Fable 5.2 requests.

**Step 1.** Add the header `anthropic-beta: server-side-fallback-2026-07-01`.

**Step 2.** Add a `fallbacks` array that names the fallback model. This cURL example uses `claude-opus-4-8`.

```bash
response=$(curl -s https://api.anthropic.com/v1/messages \
  -H "Content-Type: application/json" \
  -H "x-api-key: $ANTHROPIC_API_KEY" \
  -H "anthropic-version: 2026-10-21" \
  -H "anthropic-beta: server-side-fallback-2026-07-01" \
  -d '{
    "model": "claude-fable-5-2",
    "max_tokens": 16000,
    "fallbacks": [{"model": "claude-opus-4-8"}],
    "messages": [{"role": "user", "content": "Hello"}]
  }')
```

**Step 3.** Read the outcome with `jq`.

```bash
echo "$response" | jq -r '.model'
echo "$response" | jq -r '.stop_reason'
```

The first command prints the model that produced the message. The second shows whether the request was refused. The fallback model can decline too, so a final `stop_reason` of `"refusal"` means that the entire chain refused, and the script still needs a branch for that case.

Fallbacks are unavailable on Amazon Bedrock, Vertex AI and Microsoft Foundry, and the Batches API rejects the parameter.